List Slack Workspaces (`GET /v1/organizations/claude_tag/slack_workspaces`), part of the Claude API's beta Claude Tag API, answers a successful request with HTTP 200 and a JSON object that has two top-level members. `data` is an array of workspace objects, and `next_page` is the cursor for the following page, null on the last one. Each workspace object contains `id`, `created_at`, `settings`, `slack`, `sources`, `type` and `updated_at`. The `slack` object holds `workspace_id`, and `type` is `"slack_workspace"`.